# Worked Example: A Cold Sequence with outreach-composer

This hypothetical case shows how Claude would follow the `outreach-composer` skill from Anthropic's Small Business plugin. An owner asks for outreach to a business they have never contacted.

**Voice.** Claude reads the shared voice profile, the saved record of how the owner writes, and finds one from an earlier run. It uses that profile and skips to Step 2, since the skill warns that rebuilding each time wastes the owner's patience and produces drift.

**Hook.** Two specific facts are available: `lead-finder` shows that the prospect opened a location, and the owner once produced a relevant result for a similar customer. The skill ranks a buying signal first, a shared connection or customer second, something specific about the prospect's business that the owner can genuinely speak to third, and a result for a similar customer fourth. The new location therefore leads, with the aim of an email that could only have gone to this person.

**Sequence.** The cold outreach default is 4 messages over 3 weeks. (A warm or referral case would be 3 over 2 weeks, a post-meeting follow-up 2 over 10 days, and re-engagement of a quiet customer 3 over 4 weeks.) Each message must add something new, so the similar-customer result can carry one follow-up, useful information another, and a clean close-out the last. None says only "just bumping this."

**Self-check.** Suppose the draft opens by complimenting the prospect's business. Claude deletes that line, because everyone does it and everyone recognizes it. It rewrites any sentence the owner would not say out loud, cuts phrases the owner has never used, and asks whether the message could go to another company with two words changed. If so, it is not personalized.